**Checking throughput options for Claude on Agent Platform**

A developer who wants provisioned throughput for a Claude model on Claude Models on Google Cloud (Google managed) needs to find out which endpoint types offer it for that model. The answer is on the model's own page, linked from Google Cloud's "Anthropic's Claude on Google Cloud models" list. No such lookup is needed for pay-as-you-go, which all three endpoint types (global, multi-region and regional) take.